Dmitri is a developer working in Anthropic's knowledge-work-plugins GitHub repository. He is editing a skill in the Small Business plugin that drafts messages under the business owner's name, and he needs to point it at the place where the owner's writing style is saved.

That place is `small-business/shared/voice-profile.md`, the voice profile shared across the plugin. A skill's SKILL.md file references it by relative path:

```
../../shared/voice-profile.md
```

Pointing at the shared file matters because the owner's voice is learned once from real samples and reused by every skill that writes in their name. A correction recorded there reaches all the skills that read it, such as `outreach-composer`, `ticket-deflector` and `hiring-screener`. The file also instructs Claude to read it before writing on the owner's behalf and to use the existing profile if there is one.